**I'm renaming my Claude Code plugin a second time. Everyone has migrated from the first rename, so I planned to tidy up by overwriting that old `renames` entry. Good idea?**

Leave it in place. The `renames` map in `marketplace.json` works as append-only history, so old entries stay even once everybody has moved over. For the second rename, add another entry, since Claude Code follows the chain starting from the oldest name:

```json
"renames": {
  "formatter": "code-formatter",
  "code-formatter": "team-formatter"
}
```

Here `formatter` leads to `code-formatter`, which leads to `team-formatter`, the name now listed in `plugins`.